**Why an empty thinking block must not be dropped**

A thinking block with no text in a Claude API response can look like something to discard, but it still carries the model's reasoning, encrypted, in its `signature`. On Claude models with preserved thinking (Claude Fable 5.2 and Claude Haiku 5.5 among them), the block goes back with every other block of that assistant turn, unchanged and in the original order. The code that can damage a turn includes stream parsers, filters, and serializers. Apart from turns containing a `fallback` block, which follow a rule of their own, the requirement is to return each response's entire `content` array.